At quarter end, Amara, who runs a small asset management team, faces a stack of writing: a letter to update investors on the portfolio, a summary of a market the team is studying and a memo on a new position. She normally starts each from a blank page. Claude for Financial Services can produce these as Word documents. It can draft investment memos and committee presentations, create due diligence reports with structured findings, generate market research summaries and produce portfolio update letters. Amara can ask Claude for each document in turn, for example a portfolio update letter first and a market research summary next, and receive Word drafts in the format that her team already works with.